Parallel sessions in Claude Code, meaning several sessions running at once on the same machine, share one saved login. They also coordinate its renewal. When the OAuth token behind that login is refreshed, only one process does the refreshing at a time, rather than each session renewing it independently of the others.